**`working_directory` and `title` in a session response**

`working_directory` is the absolute path in the sandbox where the built-in tools of a Managed Agents session (beta) on Amazon Bedrock start. Anthropic's example Create Session request does not set it, and the response returns the default, `/mnt/workspace`. `title` is a human-readable name for the session and stays null until set. The example response contains:

```json
"title": "Claim 2291",
"working_directory": "/mnt/workspace"
```